When any version of another plugin is acceptable to your Claude Code plugin, you don't need an object to declare the dependency. Writing just its name, for example `"audit-logger"`, is enough, and adding a marketplace in the form `"name@marketplace"` makes Claude Code resolve it in that other marketplace, where an allowlist controls the install. Both are string entries in the `dependencies` array of `.claude-plugin/plugin.json`:

```json
"dependencies": ["secrets-vault", "audit-logger@your-shared-marketplace"]
```